On Microsoft Foundry, List Files from the beta Files API is called at `https://$ANTHROPIC_FOUNDRY_RESOURCE.services.ai.azure.com/anthropic/v1/files`, where `ANTHROPIC_FOUNDRY_RESOURCE` supplies the first part of the hostname. The curl request carries two headers: `anthropic-version` with the value `2026-10-21`, and `api-key` with the key stored in `ANTHROPIC_FOUNDRY_API_KEY`. It returns a page of file metadata objects.

```bash
curl https://$ANTHROPIC_FOUNDRY_RESOURCE.services.ai.azure.com/anthropic/v1/files \
    -H 'anthropic-version: 2026-10-21' \
    -H "api-key: $ANTHROPIC_FOUNDRY_API_KEY"
```